Four tool names containing the word "analysis" appear together in one Claude plugin's tool list, alongside ten others shown below them:

```
prophecy_analysis
prophecy_analysis_sources
prophecy_create_analysis
prophecy_delete_analysis

prophecy_add_connection
prophecy_ai
prophecy_ai_wait
prophecy_analyze_excel
prophecy_attach_fabric
prophecy_audit_chart
prophecy_branches
prophecy_create_pipeline
prophecy_create_project
prophecy_create_tables_from_gem
```

These fourteen are part of the tool set, though not the whole of it, for the plugin that Prophecy lists in the Claude marketplace as Prophecy DataGPT.